**`is_coordinated` in Compliance API project details**

`is_coordinated` is a boolean in the response of `GET /v1/compliance/apps/projects/{project_id}`, the Claude Compliance API's "Get project details" endpoint. It says what the project's conversations are. True means they are remote sessions, and false means they are chats. The flag affects other fields as well: when it is true, `is_private` is always true, `deleted_at` is always null, and `chats_count` counts remote sessions.